The Security posture results endpoint of Claude Platform's Compliance API can be called with cURL as shown below. The command sends the Compliance Access Key in the `x-api-key` header, taken from the `ANTHROPIC_COMPLIANCE_ACCESS_KEY` environment variable, and sets `anthropic-version` to `2026-10-21`. Replace `{organization_id}` with the UUID of the linked organization to read.

```bash
curl --fail-with-body -sS \
  "https://api.anthropic.com/v1/compliance/organizations/{organization_id}/security_posture" \
  -H "x-api-key: $ANTHROPIC_COMPLIANCE_ACCESS_KEY" \
  -H "anthropic-version: 2026-10-21"
```